**Explaining the unfamiliar login screen**

Several accountants called the help desk because Claude showed a login page they had never seen. Adaeze, who writes the firm's support scripts, needs an accurate answer now that the firm has replaced Claude Enterprise with Claude Desktop on 3P, the desktop app that uses a third-party provider for inference.

The flow depends on the deployment. With per-user sign-in, users sign in inside the app through AWS IAM Identity Center, Google or Workforce Identity, or Microsoft Entra ID. With the Enterprise Admin Console, users sign in with their work email, restart, then sign in to the provider.

Her script describes the path that the firm uses and tells callers two things: expect a new sign-in screen, and expect to sign in again occasionally.